**Why a "last active" column looks wrong**

A team lead tells Sergei that she has done lessons all week, yet his dashboard's "last active" column still shows an old date. Sergei, a developer at an energy company, filled that column from `updated_at` in the Claude API's List Academy Enrollments endpoint, `GET /v1/organizations/academy/enrollments`.

In an enrollment, the record of one member's progress in one Claude Academy course, `updated_at` is the RFC 3339 timestamp of the latest of these events: when Claude Academy recorded the enrollment, the last change to `status` or `badge_issued_at`, and when the member moved the enrollment to this organization. Further lessons are not among those events unless the status or badge changes, so "record last changed" is the accurate label.

The endpoint takes an Admin API key with the `read:academy` scope. It is for Claude Enterprise organizations only, excluding Claude Platform (Claude Console) organizations and those with HIPAA readiness enabled.